**Reading a request field by field: the "Restricted Agent" call**

A good way to learn tool configuration in Claude Managed Agents (beta) is to take one cURL request apart. This one creates an agent on `claude-opus-5-6` with `bash` and both web tools switched off.

```bash
curl -X POST https://api.anthropic.com/v1/agents \
  "${HEADERS[@]}" \
  -d '{"name": "Restricted Agent", "model": "claude-opus-5-6",
       "tools": [{
         "type": "agent_toolset_20260401",
         "default_config": {"enabled": true, "permission_policy": {"type": "auto"}},
         "configs": [
           {"name": "bash", "enabled": false},
           {"name": "web_fetch", "enabled": false},
           {"name": "web_search", "enabled": false}
         ]
       }]}'
```

**`"${HEADERS[@]}"`** expands a bash array of four `-H` options: `Content-Type: application/json`, `x-api-key` with your key, `anthropic-version: 2026-10-21` and `anthropic-beta: managed-agents-2026-04-01`.

**`type`** identifies the entry. The value `agent_toolset_20260401` attaches the built-in agent toolset, and an entry of this type accepts both a `default_config` object and a `configs` array.

**`default_config`** states what applies to the toolset's tools unless something more specific says otherwise. Here the tools start enabled and use the `auto` permission policy. Under `auto`, a call can pause for approval; answer `deny` when the run has no one watching it, and never `allow` all paused calls.

**`configs`** holds the more specific settings. Each of its three objects selects a single tool with `name` and replaces the default for it, so `"enabled": false` wins over the default `"enabled": true` for that tool.

Taken together, the last two fields show the recipe for limiting an agent to part of the toolset. Enable by default, then list every tool to be turned off. To limit the agent differently, edit the list: deleting the `bash` object, for instance, leaves `bash` under the enabled default while `web_fetch` and `web_search` stay disabled.